A data engineer supporting a payer's integrity unit notices that one suspicious billing pattern can be written entirely as a query: join the claims to a published table, flag anything over a limit. She wonders how to turn that into a permanent automated rule.

In the fraud-detection skill of Anthropic's anthropics/healthcare repository, this is the case for a deterministic detector proposal. The skill's propose-detectors step uses that form when a pattern is a SQL join plus a threshold against a citable reference table. The proposal takes the shape of a script stub matching this naming pattern, where NN is the detector number:

```
scripts/dNN-*.js
```

The stub isn't handed straight to a reviewer. According to PROPOSE-DETECTORS.md, it goes through a false-positive gate before it is worth review, so the engineer only spends time on candidates that cleared that test.